**How tres-asc845-swap-reprice-skill treats different swap shapes**

In the TRES Finance plugin for Claude Code, the tres-asc845-swap-reprice-skill reprices inflows (assets received) so they equal outflows (assets surrendered). Its method for a parent transaction depends mostly on the number of inflows.

| Shape | Treatment |
| --- | --- |
| One outflow, one inflow | The inflow takes the outflow's fiat value. |
| Many outflows, one inflow | The inflow takes the sum of all outflow fiat values. |
| One outflow, many inflows | The difference is shared by token amount. |
| Many outflows, many inflows | The difference between the totals is shared by token amount. |
| Only outflows or only inflows | Skipped, because the swap is not complete. |

The single-inflow shapes use direct assignment. If two outflows were worth $60 and $40 and the lone inflow were recorded at $97, its new value would be $100.

The many-inflow shapes adjust each existing value instead of replacing it. With `totalInflowTokens` as the sum of all inflow amounts, the skill computes `difference = totalOutflowFiat - totalInflowFiat`, then sets `newFiatValue = inflow.fiatValue + (difference * inflow.amount / totalInflowTokens)` for each inflow.

Two rules refine the distribution. When `totalInflowTokens == 0`, every inflow gets an equal share of the difference. The last inflow in the group absorbs rounding by taking the remainder, so the two sides match exactly.

Separately, any subtransaction with `isManualFiatValue == true` is flagged for user review, since it was manually repriced earlier. The canonical implementation of this logic is in `scripts/reprice_swaps.py`.